**Upgrade checklist by role: Claude Code 2.1.336**

A team that moves to Claude Code 2.1.336 can divide the review of its changes by role. Each item states what changed and what to look at.

**Administrators**
- [ ] Review the hooks saved in Anthropic's Enterprise Admin Console. For an organization managed there, Claude Code now applies hooks and a status line along with its other settings, and hooks already saved in the console are included.

**Developers in large repositories**
- [ ] Name a folder in Glob patterns when the files are known to be there. Glob, the file-matching tool, now searches only the named folder, which improves its speed. With `src/**/*.ts`, for example, only `src` is searched.

**Developers who fetch pages from slow sites**
- [ ] Decide whether the new WebFetch limit suits the work. The tool gives up after 30 seconds with no data from a site, down from a minute or more. Setting `CLAUDE_CODE_WEBFETCH_SILENCE_MS` changes the limit, and a value of 0 turns it off.

**Anyone who switches models**
- [ ] Do not expect retired models in the menu. The `/model` command leaves them out, apart from the one in use.

**Authors of mods**
- [ ] Look at the two added APIs. A mod can hold a long-lived child process with `$.process.open`. It can use `view.isScrolledBack` to tell when the fullscreen transcript is scrolled away from the bottom.